Regulatory filings, market reports and internal data are three bodies of information that Anthropic says Claude can connect insights across. The finance work Anthropic claims for Claude starts at entry-level analysis and extends to advanced predictive modeling, and the claim is not tied to any one model version. Anthropic presents this as the financial analysis use case on its page about Claude in Microsoft Foundry.